**My Claude Code evals start from old commits, but I want to test my new CLAUDE.md. How do I combine the two without Claude seeing the checks?**

Build a scratch checkout per eval, as the example loop in Claude Academy's AI-native SDLC playbook does. Each eval is a JSON file whose `from` field names its starting commit.

```bash
cp -r evals /tmp/evals   # once, before any run
# then, for each $eval:
git worktree add -q --detach /tmp/run "$(jq -r '.from' $eval)"
rm -rf /tmp/run/evals /tmp/run/.claude
cp -r CLAUDE.md .claude /tmp/run/
git -C /tmp/run add -A && git -C /tmp/run commit -q --allow-empty -m "configuration under test"
```

The old code is now paired with the tested branch's CLAUDE.md and `.claude/`. Removing `evals/` keeps the run from coming across its own checks in the repo, and grading uses the copy in `/tmp/evals`, made before any run.